# Briefing for the reviewing attorney: reading a use-case-triage result

Every output of the privacy-legal plugin in Anthropic's claude-for-legal repository is a draft for attorney review. Its `use-case-triage` skill classifies a processing activity as PROCEED, PIA REQUIRED (a privacy impact assessment is needed), DPIA MANDATORY (a regime-mandated data protection impact assessment) or STOP. Four points help in checking a result.

**A `[PROVISIONAL]` tag signals generic assumptions.** When the user says "provisional," the skill runs without a playbook and classifies from general privacy-law principles, not from the company's configured commitments. It assumes a lawyer role, a middle risk appetite and US jurisdiction, meaning the CCPA plus common federal sectoral baselines. The tag belongs on the reviewer note and on every finding block. The output should end with this note:

> "That was a generic run against default assumptions. Run `/privacy-legal:cold-start-interview` to get output calibrated to YOUR practice — your regulatory footprint, your privacy policy commitments, your risk appetite. 2 minutes."

**A CCPA exemption is not clearance.** The skill states that an activity falling outside the CCPA under § 1798.145(e) because it is GLBA-covered must still meet GLBA restrictions, such as § 6802(a)-(c) on sharing nonpublic personal information. The exemption only shifts the governing framework to GLBA.

**Health data has its own federal check.** According to the skill, the HIPAA Privacy and Security Rules apply to protected health information that a covered entity or business associate holds. They restrict use and disclosure, call for breach notification at 500+ records, and require a BAA (business associate agreement) for any vendor.

**DPIA MANDATORY does not depend on internal policy.** The house trigger is the team's own PIA criteria. If the mandatory trigger of any applicable regime is met, the classification is DPIA MANDATORY, or the equivalent regime-specific mandate, whether or not the house trigger was met.